**Four different database URL settings?! Do I really have to fill in every one to run Claude Managed Agents on my own PostgreSQL?**

Only `store.database_url` (`CMA_STORE__DATABASE_URL`) is required on a self-hosted Claude Managed Agents server with `store.backend: postgres`. The other three are optional, and each one takes the value of `store.database_url` when unset:

- `store.control_database_url` is for the server's own upkeep connections, such as its heartbeat.
- `store.listen_database_url` is for the one connection that listens for notifications.
- `store.migrate_database_url` is what the server's `migrate` command connects with.

One case calls for overrides. A connection pooler in transaction mode can't carry the listener connection or the `migrate` connection, so if your main URL goes through such a pooler, those two need different strings.